Nadia, an employment lawyer who drafts many memos, finds the bracketed markers in her drafts cluttered and would like them switched off.

She tries `/employment-legal:customize`, the skill for adjusting settings in the employment-legal plugin from Anthropic's anthropics/claude-for-legal repository. Under a rule titled "Flag guardrail degradation", the skill calls three things load-bearing and tells Claude not to remove them: the pre-flight citation check, source attribution tags, and `[verify]` tags on cited statutes. The plugin's README explains that citations are tagged by source so a lawyer knows which came from a research tool and which need checking.

The `[review]` flag is handled a little differently. It is load-bearing too, but Claude is to explain the trade-off before adjusting it. Nadia can therefore discuss changing `[review]` after hearing that trade-off, while the other three stay in place.